Reading results, as opposed to producing them, is the developer's role for one category of Claude API tools. If an assistant must search the web, fetch web content or execute code in a sandbox, Anthropic can run those operations itself, leaving the application to enable the tool and consume the answer. The application still steps in when the loop pauses or when the same turn also calls a client tool. The category is called server-executed tools.